# Which Claude models let you switch thinking off

A developer who wants a Claude model to reason less has two candidate settings in the Messages API. The `thinking` field selects a thinking mode, and effort (`output_config.effort`, from `low` up to `max`) sets how many tokens the model spends. Whether the first setting can turn thinking off varies from model to model.

**Models that always think.** Adaptive thinking is always on for Claude Opus 5.5 and Claude Sonnet 5.6. Both answer `thinking: {"type": "disabled"}` with a 400 error, whatever the effort level, and Claude Sonnet 5.6 refuses the `"between_tools"` type in the same way. That leaves effort as the main control over how much these two models reason and what each request costs. An application that used to run without thinking and now targets Claude Sonnet 5.6 should remove the `thinking` field (`Thinking` in C# and Go) and try `low` effort first.

**Models with a conditional off switch.** Claude Haiku 5.5 and Claude Opus 5 return the 400 error for disabled thinking in two cases: at `xhigh` or `max` effort, and together with a per-message effort change, which is a switch of level partway through a conversation.

On Claude Haiku 5.5, thinking happens unless you turn it off, and it draws on `max_tokens`, so the limit must leave room for it. Lowering effort reduces it. At `high` effort or below it can be disabled outright, at the price of holding one effort level for the whole conversation:

```python
client = anthropic.Anthropic()

response = client.messages.create(
    model="claude-haiku-5-5",
    max_tokens=4096,
    thinking={"type": "disabled"},
    output_config={"effort": "medium"},
    messages=[{"role": "user", "content": "Label this review as positive or negative: The zipper broke."}],
)
```

Changing `"medium"` to `"xhigh"` in this Python call makes it fail.